# Troubleshooting: Claude Desktop doesn't pick up Enterprise Admin Console settings

**Applies to:** Claude Desktop 3P deployments whose configuration Anthropic hosts in the Enterprise Admin Console. In these deployments, the app downloads its settings after the user signs in and sends model requests to the organization's inference provider.

**Start here.** In Claude Desktop, open **Help > Troubleshooting > Generate Diagnostic Report**. The report shows where the app read its configuration from. Then match the symptom below.

### The user clicked Restart and still sees standard Claude Desktop

Confirm in the console that the **Connection** page, under **Organization settings > Desktop 3P**, was saved. Then ask the user to quit the app, open it again, and restart when the prompt appears.

### Sign-in reports that the browser couldn't be verified

Allow these three hosts on the network:

* `captcha.claudeusercontent.com`
* `hcaptcha.com`
* `*.hcaptcha.com`

### "Can’t reach api.anthropic.com"

Restore the device's access to `api.anthropic.com`. Claude Desktop retries in the background. Quitting and reopening the app makes it retry immediately.

### "Couldn’t load your organization’s configuration"

Look for a proxy or web filter that is replying in place of `api.anthropic.com`. A 403 block page is one example of such a reply.

The last two messages involve the same host but call for different checks. The first asks for access to the host to be restored, while the second points at something on the network that answers the request instead of the host.